The beta header `output-300k-2026-03-24` applies on the Message Batches API, where it supports up to 300k output tokens. It covers five Opus models: Claude Opus 4.6, Opus 4.7, Opus 4.8, Opus 5, and Opus 5.5. It also covers Claude Sonnet 4.6, Sonnet 5, and Sonnet 5.5, plus Claude Haiku 5.5. Claude Fable 5.2 is absent from the list of supported models.